**Operations fact sheet: ticket-summary service (Rust, Claude API)**

This sheet is for on-call engineers who did not write the service. It calls Claude through the Anthropic Rust SDK, the `anthropic` crate, which is in beta.

**Encryption library.** The team chose the TLS library that ships with the host operating system over rustls. That choice is a Cargo feature, meaning an optional build switch of the crate, and it was made with this command:

```bash
cargo add anthropic --features native-tls
```

**Traces.** Each SDK request appears as an OpenTelemetry span, a record of one operation within a trace. Two things must both be true for this to work. The crate needs the feature `opentelemetry-0_33`, typed with a hyphen ahead of `0` and an underscore ahead of `33`, and the application must register a tracer provider for the SDK to send spans to. If spans go missing, check both. The `telemetry` entry at https://docs.rs/anthropic shows the setup.

**Logs.** Logging is separate from spans and goes through the `tracing` crate. With a subscriber such as `tracing_subscriber::fmt::init()` in place, running under `RUST_LOG=anthropic=debug` shows every request and response.

**API version.** If someone asks which Claude API version the service uses, the SDK version described here sends `2026-10-21`. That date is not the crate's release number.

**Escalation.** A fault that seems to lie in the SDK rather than in our code becomes a GitHub issue at https://github.com/anthropics/anthropic-sdk-rust/issues. Questions and suggestions about the SDK use the same address.